To shut down the right connection when a Zoom RTMS media stream ends, a Python app must find the client it opened for that stream. The example in the partner-built Zoom plugin (anthropics/knowledge-work-plugins) stores each client at join time, where `client.join(payload)` works with either `meeting_uuid` or `session_id`. Any of the three stop events, `meeting.rtms_stopped`, `webinar.rtms_stopped` and `session.rtms_stopped`, then triggers `leave()` and removal. The lookup key in the dict is the payload's `rtms_stream_id`.

```python
stream_id = payload.get('rtms_stream_id')

# on a started event
client = rtms.Client()
clients[stream_id] = client
client.join(payload)

# on a stopped event
clients[stream_id].leave()
del clients[stream_id]
```